**An alternative to Bedrock behind Claude apps gateway on AWS**

Teams running Claude apps gateway on AWS are not limited to Amazon Bedrock for model access. Those who want the Claude API operated by Anthropic, while authenticating with AWS and paying through AWS Marketplace, have a second option that takes the same position in the architecture, either instead of Bedrock or next to it. The Bedrock-scoped IAM permissions, credentials, and upstream entry from the AWS example deployment do not carry over, though everything else does. That option is Claude Platform on AWS.